**Why not just set Claude Opus 5.5 to low effort if I want speed?**

*Seems easier than injecting a clock into every request.*

Lower effort is the stronger lever in both directions. In Anthropic's measurements on the Claude API, moving a single Claude Opus 5.5 agent from `medium` to `low` effort saved more time and cost than adding a "time matters" sentence and an elapsed-time clock, and it also gave up more score.

| Benchmark | Score at `low` versus `medium` | Time on the typical task |
| --- | --- | --- |
| DRACO (deep research) | 13.3 points lower | 84% less |
| HLE (Humanity's Last Exam) | 3.4 points lower | 30% less |
| Physics set (internal, research-level) | 14.0 points lower | 47% less |

For comparison, the sentence and clock at `medium` cost 4.1 points on DRACO and cut typical-task time by 47%.